**Q: Does Workload Identity Federation reach org management on the Claude Platform too? And can I keep permissions narrow?**

Both answers are yes. Workload Identity Federation (WIF), which replaces static API keys with short-lived, scoped credentials issued at request time, is compatible with the Admin API, the API used for organization management. Anthropic frames this as a way to run a whole organization without static keys. For narrow permissions, federation rules can be configured for least-privilege access through fine-grained scopes. A federation rule is what binds an external identity, such as an Azure managed identity or an AWS IAM role, to a service account on the Claude Platform.